**New to this: I want Claude Security to scan a few of our GitHub repos. How does it get permission to read them?**

Through the Claude GitHub App, found at github.com/apps/claude. An owner installs the app and grants it access to the repositories you want scanned. The same method applies whether the code is on GitHub.com or on GitHub Enterprise Server. If you run GitHub Enterprise Server, the instance must also allow inbound traffic from the IPs on the Outbound IP addresses list. Claude Security is in beta on Claude Enterprise plans. Other Git providers, such as GitLab, work differently: they use the repository's https address and an auth token instead of the app.